Some API work belongs in a single workspace, and other work involves admin endpoints or several workspaces. The Claude Console offers keys for either case: they can be limited to one workspace, or they can work on admin endpoints and in all workspaces the account can reach. Both choices are available for personal keys, which act as a user, and service account keys, which act as a service account.